A size estimate that looks too small for a cached Claude conversation has probably skipped the cached portion. Under prompt caching, everything up to the last cache breakpoint is absent from `input_tokens`, so summing only input and output undercounts the next request. Code that uses this figure to time an on-demand compaction request (the beta summarization feature, header `compact-2026-09-04`) could then compact later than intended. The missing tokens are reported in two other `usage` fields, which belong in the total: `cache_creation_input_tokens` and `cache_read_input_tokens`.